**Reference card: streaming additions in the Anthropic PHP SDK, May to July 2026**

A delta is an incremental piece of content delivered while a stream is open. The Anthropic PHP SDK added streaming capabilities in five releases during this period.

- **0.24.0 (2026-05-21): thinking token estimates.** With the `thinking-token-count` beta, thinking block deltas carry estimated tokens when streaming. The figures are estimates, and the feature was released as a beta.
- **0.31.0 (2026-06-24): system message events.** The client gained support for `system.message` streaming events.
- **0.34.0 (2026-06-30): event deltas.** Claude Managed Agents event delta streaming was added.
- **0.37.0 (2026-07-16): accumulator helper.** A session delta accumulator was added for `agent.message` previews.
- **0.38.0 (2026-07-22): thread deltas.** Managed Agents threads delta streaming was added.

Several of these releases and their neighbors carried other features. Version 0.25.0 (2026-05-28), which followed the thinking token beta, added mid-conversation system blocks and the `usage.output_tokens_details` field. Besides event deltas, 0.34.0 delivered agent overrides, reverse pagination, vault credential injection scoping, and agent and deployment webhook events for Managed Agents. Version 0.36.0 (2026-07-02) added the `agent-memory-2026-07-22` beta header. MCP Tunnels support shared 0.37.0 with the accumulator, and 0.38.0 paired thread deltas with Managed Agents model effort and initial session events.

A PHP interface that previews `agent.message` content with the SDK's helper needs 0.37.0 or later. If it also streams thread deltas, the requirement becomes 0.38.0.